Nadia administers developer tools at an insurance company and recently narrowed which AI models staff may pick. Soon after, several engineers told her that Claude Code no longer opens. Their screenshots show one of two messages:

```
Claude Code can't start: your organization's managed settings block the default model
Claude Code can't start: your organization allows only the models listed in "availableModels"
```

Both trace back to managed settings, the configuration that an organization imposes on Claude Code. In the first case, those settings block the default model. In the second, the organization permits only the models named in `availableModels`. Either restriction can make Claude Code refuse to start. The shared opening, `Claude Code can't start:`, followed by a mention of models tells Nadia to review her model restrictions instead of the engineers' installations.